# State Machine: What a Mid-Stream Refusal Turns Into

A stream consumer for the Claude API can model server-side fallback (beta header `server-side-fallback-2026-07-01`, which retries a refused request on another model) as states. This machine covers refusals that come after output has begun.

**State A: requested model writing.** `message_start` named the requested model. It also supplied `usage.service_tier`, `usage.inference_geo` and `usage.speed`, which describe this opening attempt even if another model takes over.

On a refusal, the stream moves to B or C.

**State B: handover.** The open block closes and a `fallback` block arrives as a start event and a stop event (`content_block_start`, `content_block_stop`) without deltas. The fallback model continues on the same stream, and everything received earlier stands. It can call tools as the requested model could. To learn its name, take `to.model` from the last `fallback` block, or find the `fallback_message` entry in the final `message_delta`.

**State C: refusal returned.** No further model runs. These conditions lead here:

| Condition | Scope |
| --- | --- |
| A tool-use block is still open | Client, server and MCP tools |
| A strict tool call is cut off | The requested or a fallback model is later than Claude 5.5 |
| Text has gone out and the request has a JSON output format | The requested or a fallback model is later than Claude 5.5 |

The last two rows concern structured outputs and strict tool use, and they exist only on streams. Other schema-related stops apply with or without streaming, so a request with a schema should never assume state B.

In the open-tool case, treat the block's input as possibly incomplete. The refusal can still include a token for a retry of your own. Sent without streaming and without a schema, the same request would have been retried at this point.